# Content mode in Claude API OpenTelemetry tracing

A content mode is the setting that decides whether OpenTelemetry spans from the Claude API and the Anthropic SDK include model prompts and responses. A span is one step in a trace, such as a model request or a tool use. Every destination, meaning a place that the API delivers traces to, has its own content mode, and so does every SDK client. You choose a destination's mode when you add the destination, and a client's mode when you configure the SDK.